To let one team import its claude.ai history before the rest of the organization, an admin of Claude Desktop on 3P (Claude Desktop on a third-party provider) can enable Claude.ai data import group by group. Overlapping membership needs attention: for someone in more than one group, the highest-ranked policy that sets the import option is the only one that counts. This staged rollout is configured through permission policies in the Enterprise Admin Console.